`items` is the read-only attributes list returned by the `anthropic_beta_rbac_groups` data source in the Anthropic Terraform provider, which is in public beta. Every entry describes one RBAC (role-based access control) Group through six read-only attributes:

- `created_at` (String)
- `id` (String)
- `name` (String)
- `role_ids` (List of String)
- `source_type` (String)
- `updated_at` (String)

Five of the six are strings, and `role_ids` is the only list.